Questions about what is held in Meeting.ai span many topics: workspaces, sharing, tags, exports, Drive files, contacts, action items, transcripts, notes, and the meetings themselves. A user may also simply want to know what Meeting.ai is able to do. Both kinds of question are assigned to one skill in the Claude marketplace's Meeting.ai plugin, named meeting-ai-overview.